Brokered sign-in in Claude Desktop on 3P leaves the Microsoft Entra credential with the operating system's identity broker on Windows or macOS. The broker holds it and renews it silently from the device's primary refresh token. The app stores only a reference to the signed-in account, not a refresh token. The exception is a sign-in that falls back to the browser, after which the app stores any refresh token that Entra ID returns.